**No prompt now, possible prompts later**

When Claude arranges to resume a task at a later time in Claude Desktop on third-party (3P) 20.12914.0 or later, the user isn't asked for approval at that moment. That doesn't approve the later work in advance. Once the time arrives and Claude continues, the task's permission mode governs its steps, and a step that prompts for approval holds until the user responds. This is how approval works for reminders that Claude sets.